**startVideo, stopVideo and the camera methods (Zoom Video SDK for Web)**

`startVideo(options?)` starts the camera and `stopVideo()` stops it; each returns `ExecutedResult`. They belong to `Stream`, the media object that `getMediaStream()` returns after a Zoom Video SDK for Web session is joined. Three related methods handle camera devices: `getCameraList()` returns a `MediaDevice[]`, `getActiveCamera()` returns the active camera's ID as a string, and `switchCamera(cameraId)` changes to another camera.

```typescript
stream.startVideo();
const cameras = stream.getCameraList();    // MediaDevice[]
const activeId = stream.getActiveCamera(); // string
stream.switchCamera(cameraId);
stream.stopVideo();
```